Every hour, Lena's scheduled job fetches a new access token for the upstream gateway. She overwrites the token file in place, and now and then a request from her sandboxed workload fails at that moment.

She runs `srt-proxy`, the HTTP proxy of Anthropic Sandbox Runtime, with `--parent-proxy` and `--parent-proxy-token-file <path>`. The proxy reads the bearer token from that file for each tunnel, and a request that reads a half-written file fails. The way to renew the token is to write a new file and rename it over the old one.

The file can't be a pipe. The token is sent only to the parent proxy, as `Proxy-Authorization: Bearer`. If the file is bad at start, srt-proxy prints a warning on stderr, and requests fail with a 502 until the file holds a token.